If you expect roughly 1,500 tokens of JSON and thinking combined from Claude structured outputs, allow around 3,000. Room for about double the anticipated output, counting thinking, is the target when resending a request whose JSON was cut off. You can recognize that failure by `stop_reason: "max_tokens"`. The setting to raise is `MaxTokens` for C# and Go, `maxTokens` for Java and PHP, and `max_tokens` in languages such as Python.